Two tool calls run in the same self-hosted sandbox under the Claude Managed Agents beta, and the developer wants the first to be unable to interfere with the second. Anthropic cannot provide that separation. How the executions are isolated from each other is decided and built solely by the party that hosts the sandbox. The reason is the location of Anthropic's security boundary, which ends at the sandbox and does not extend to the individual tool executions within it.